**Q: After creating a Managed Agents vault in Java, which value should my database keep so later calls can refer to it?**

Keep the ID from `vault.id()`. Vaults in Claude Managed Agents hold MCP server credentials, and their IDs carry the prefix `vlt_`, as in `vlt_01ABC...`. That value is what you pass in three places in the beta API of the Anthropic Java SDK: when adding a credential, when attaching the vault to a new session, and when archiving the vault.

```java
client.beta().vaults().credentials().create(vault.id(), params);

client.beta().sessions().create(SessionCreateParams.builder()
    .agent(agent.id())
    .environmentId(environment.id())
    .asyncTools(BetaManagedAgentsSessionAsyncToolsEnabledParams.builder().build())
    .addVaultId(vault.id())
    .build());

client.beta().vaults().archive(vault.id());
```

The prefix also helps when reading logs, since environment IDs start with `env_` and vault IDs start with `vlt_`.